**Design note: how a Rust MCP client uses structured tool output**

A Model Context Protocol (MCP) tool result has a `content` list of blocks, and it may also have a `structured_content` value. The Rust client in the "Build an MCP client" tutorial (docs version 2026-07-28) makes three decisions about structured output.

**Validate before use.** A tool can declare an output schema that describes what it returns. As soon as a call succeeds, the client runs `self.validate_tool_output(name, &tool_result)?`. The check comes ahead of both the application's own use of the data and the forwarding of the result to Claude.

**Let the application read the data directly.** `structured_content` is a JSON value that client code can inspect without parsing prose. The client demonstrates this by reporting a count whenever the value is an array:

```rust
if let Some(Value::Array(items)) = &tool_result.structured_content {
    final_text.push(format!("[{name} returned {} items]", items.len()));
}
```

The line goes into `final_text`, the output returned for the user's query. A structured value of any other shape produces no such line.

**Do not rely on a text copy.** The payload sent to Claude is normally built from the result's text blocks. Servers SHOULD include the serialized JSON of a structured result in a text block, but that wording leaves room for servers that omit it. Sending an empty result would hide data that the tool did return, so the client fills the gap:

```rust
if payload.is_empty() {
    if let Some(structured) = &tool_result.structured_content {
        payload = structured.to_string();
    }
}
```

The fallback applies only when the joined text is empty. If the server supplied text, that text is what Claude receives.